**Q: What happens if I accidentally point my Anthropic Terraform config at a different organization's ID and credentials?**

Since version 0.2.0 of the Anthropic Terraform provider (2026-12-15), changing `organization_id` and the credentials to another organization makes `plan`, `apply` and `destroy` stop with "Resource belongs to another organization", and state stays as it was. Before that, Terraform dropped organization-level resources such as workspaces from state and created them again in the new organization. The check has three gaps. The provider can't make it when `organization_id` is `unchecked`, for RBAC groups and their members, or for a resource that an earlier version created and nothing has updated since.